# From seed to logs: how the desk_agent results came about

The latency cookbook in anthropics/claude-cookbooks rests on `desk_agent`, an eval of an auto-claims desk assistant at a made-up insurer. Its results were produced in this order.

**First, generation.** The tasks were generated a single time from a fixed seed, recorded in `meta.json`. The result was 154 tasks in `data/final/`, split into 50 letters, 54 quotes and 50 pre-screens.

**Then, answer keys.** A solver applying the policy manual's rules computes each key, so a key depends only on the manual and the task's own material.

**Next, packaging.** The tasks, system prompt, simulated tools and graders went into the package, but the generators and solvers do not ship. Loading the tasks never generates anything. The manual's text lives in `_gen/`, where the notebook's one-off demos also read it.

**Then, the sweep.** The cookbook's authors ran their own loop in rounds, and each round ran every task once per setting in a shuffled order. A one-line session label, fresh in every round, began each batch's system prompt. It kept batches from sharing a cache and also determined each batch's order.

**After that, exclusions.** Some attempts were left out, among them those whose first call found the cache cold. `results/README.md` lists and counts them, and `results/sweep.jsonl` keeps one line for each attempt that counts.

**For readers today.** No script in the package reruns the full sweep. The notebook offers `run_task()`, which obeys the same rules as the authors' loop but ends a task at `TIME_LIMIT`, a limit their loop did not have. It also does not add the session label.